"Not yet supported" was the whole explanation a hair salon booking app got back when it tried to hand calendar credentials to a conversation that was already open. The developer's flow created the conversation on page load and added credentials once the stylist had signed in.

In Claude Managed Agents, vault IDs are references to credentials for MCP servers, and the `vault_ids` field is create-only. The SDK does expose a `vault_ids` update parameter, which makes the call look valid, but the API rejects it with that message.

The fix is to reorder the flow: complete the stylist's sign-in first, then pass `vault_ids` when creating the session. This limit differs from the rule for MCP servers themselves. `agent.mcp_servers` can be changed later with `sessions.update()` on an `idle` session, while the vaults must be attached at creation.